An e-learning company has two Kubernetes clusters, one on Google Kubernetes Engine (GKE) and one on Amazon EKS. It wants agents to run students' code exercises through self-hosted Claude Managed Agents, and it is considering ordinary containers for the sandboxes. The question is which cluster qualifies.

Running sandboxes under `runc`, the standard container runtime, requires a cluster outside GKE, so only the EKS cluster is a candidate. The sandbox values file, `cma-values.yaml`, must set `platform` to `eks`, `aks`, or `generic`. For this company the line reads:

```yaml
platform: eks
```

Choosing `runc` waives only the sandboxed runtime, meaning gVisor or Kata. The cluster must still meet the rest of the requirements for other clusters. Anthropic recommends gVisor or Kata, and `runc` is meant for nodes that can run neither, since agents' commands then share the node's kernel.